`TUNNEL_TOKEN` is the environment variable whose Secret reference shows which connect token Secret each pod of a Helm-installed Claude Enterprise MCP tunnel reads. For an install named `mcp-tunnel`, print those Secret names with:

```bash
kubectl -n mcp-tunnel get pods -l app.kubernetes.io/instance=mcp-tunnel,app.kubernetes.io/component=gateway \
  -o jsonpath='{..env[?(@.name=="TUNNEL_TOKEN")].valueFrom.secretKeyRef.name}'
```

Go on with the token replacement only when the new Secret's name is present and no other name is.